`items.execution_identity` in the `anthropic_beta_agents` data source is the execution principal for runs of a Claude Managed Agents agent, meaning the identity that those runs carry. The data source is part of the Anthropic Terraform provider, currently in public beta. This read-only attribute is always present. When runs carry no customer-named principal, its value is:

```json
{"type": "service_account"}
```